**Mounting a repository, file or memory store into a session's container**

When a Claude Managed Agents session needs a GitHub repository, a file or a memory store available in its container, the item is mounted at session creation. Those three are the supported kinds. The request may omit this part, because it is optional. In the beta Claude API, each item to mount is an entry in the `resources` array of `POST /v1/sessions`.